**`/v1/oauth/token`: two grants, shared client authentication**

`https://auth.claude.com/v1/oauth/token` is the token endpoint of Claude Platform OAuth (beta). Both of its grants carry client authentication, shown here as `client_id`, `client_assertion_type`, and `client_assertion`. The `authorization_code` grant adds `code`, the PKCE `code_verifier`, and a `redirect_uri` identical to the authorization request's. The `refresh_token` grant adds only `refresh_token`.

```json
{
  "grant_type": "authorization_code",
  "code": "<code from the callback>",
  "redirect_uri": "https://app.example.com/callback",
  "code_verifier": "<PKCE code verifier>",
  "client_id": "<client ID>",
  "client_assertion_type": "urn:ietf:params:oauth:client-assertion-type:jwt-bearer",
  "client_assertion": "<JWT from the identity provider>"
}
```